Every Monday, Priya, a sales operations lead at a furniture wholesaler, asks the data team in a shared channel for last week's order totals by region. An analyst runs the query in Snowflake, pastes a screenshot, and the follow-up questions wait until someone is free again.

Claude Tag's Snowflake connector fits this routine. Once an admin connects it, Claude can run read-only queries against the company's Snowflake warehouse in any channel where the connector is on. Priya can mention `@Claude` in a thread, ask about orders, and get the answer with charts in that thread.

The admin sets it up under **Organization settings > Claude Tag > Claude's connectors** by clicking **Add** and selecting **Snowflake**. Claude queries the databases and schemas that its read-only Snowflake role is scoped to.